# Decision Guide: Choosing a QuickDesign Meta Analytics Command

The QuickDesign CLI offers three commands for examining a user's own Meta ad performance. The right one depends on the question.

**How is the whole account doing over time?** Use `quickdesign meta insights`. It returns an account-level timeseries alongside the previous period, reads from the live Meta API, and takes 10–30 seconds. The period is set with a preset or with explicit dates.

```bash
quickdesign meta insights --account act_X --preset last_30d --human
quickdesign meta insights --account act_X --since 2026-05-01 --until 2026-05-31
```

**How is each creative doing?** Use `quickdesign meta report`, keeping in mind that this per-creative report is cached and can trail what is really happening.

**Which ads should be killed or scaled?** Use `quickdesign meta radar --account act_X`, which grades creatives. The QuickDesign skill pairs each of its four categories with a recommendation.

| Category | Meaning | Recommendation |
|---|---|---|
| `winner` | High grade and meaningful spend | Scale budget |
| `high_potential` | High grade, low spend | Push more budget to test |
| `iteration_candidate` | Middling metrics | Iterate on the creative (new hook or visual) |
| `underperformer` | Low grade | Pause or kill, and reallocate |

**Do the report or radar numbers look stale?** Add `--compute`, which re-syncs the data before grading.

```bash
quickdesign meta radar --account act_X --compute --human
```

The skill says to run this a single time and then read the numbers again. It warns against repeating `--compute` in a loop, because each run takes about 30–90 seconds and hits the Meta API hard.